Seedance 2.0 Reference-to-Video (R2V) burns captions into the pixels when a prompt has quoted speech, and the QuickDesign skill in anthropics/claude-plugins-community reports that these captions hallucinate: partial sentences, paraphrased words, wrong timing. The skill therefore says always to add this line:

```
No subtitles or on-screen text.
```

When captions are actually wanted, `quickdesign video subtitle` adds them after generation through a dedicated endpoint that runs real ASR (automatic speech recognition).